**Q: I've integrated plenty of APIs. Skip the tour: which function do I call for Claude, and what do I have to put in the request?**

Call `messages.create` on the SDK client. A Claude API request specifies three things:

- `model` picks which Claude model handles the request.
- `max_tokens` caps how long the response can be.
- `messages` holds the list of messages, each with a `user` or `assistant` role.

In the Anthropic TypeScript SDK, assuming `client` came from `new Anthropic()`, that looks like this:

```typescript
const response = await client.messages.create({
  model: "claude-sonnet-5",
  max_tokens: 2048,
  messages: [{ role: "user", content: "Hello, Claude" }],
});
```

Here `claude-sonnet-5` answers, and 2048 is the ceiling on response length.